The first project's Docker network must not be used by your MCP servers if you want the no-gap change for a Claude Enterprise MCP tunnel on Docker Compose. That method starts a second Compose project from the same directory before it stops the first, and the second project receives a separate network. This requirement is one of four that must all hold. When your servers do use that network, deploy the change with a gap.